# FAQ: What the AI Fluency Index Cannot See

**Which behaviors did Anthropic's AI Fluency Index (February 2026) measure?**
It assessed 11 of the 24 behavioral indicators in the 4D AI Fluency Framework, namely those directly observable in Claude.ai conversations. Behaviors concerning the responsible and ethical use of AI outputs all occur outside the chat, so none were captured.

**How was each behavior scored?**
Scoring was binary: present or absent, per conversation. That likely misses nuance such as partial or arguable demonstrations and overlapping signals between behaviors.

**Does silent checking count?**
No. A user who compares Claude's claims with their own knowledge, without saying so, leaves no trace. The gap seems especially relevant to artifacts (code, documents, interactive tools), which people might judge through testing and practical use.

**So do users really evaluate artifacts less?**
They showed less evaluation inside the conversation, and the report gave three candidate reasons. Evaluation may happen elsewhere, by running code, testing an app or sharing a draft with a colleague. Work that looks finished may simply be treated as finished. Or artifact tasks may prize aesthetics or functionality over factual precision, as designing a UI does compared with writing a legal analysis.

**How did Anthropic plan to fill these gaps?**
The report listed three plans. Qualitative methods would assess behaviors that Claude.ai conversations don't reveal. Cohort analyses would compare new users with experienced ones. Causal work would test questions such as whether encouraging iterative conversations leads to greater critical evaluation.